Task-by-task differences on DeepResearch Bench II, as Anthropic measured them on November 3, 2026, ordered three settings clearly on the 44 fully graded research tasks. Claude Fable 5.1 at `high` effort led Claude Opus 5.5 at `medium` by 2.8 points (95% interval 1.4 to 4.3) and Claude Sonnet 5.5 at `high` by 5.2 (4.0 to 6.5). Opus 5.5 led Sonnet 5.5 by 2.4 (1.0 to 3.8). Across all 50 tasks, both gaps against Sonnet 5.5 had intervals spanning zero: -2.2 (-7.6 to 3.2) for Opus 5.5 and 0.2 (-5.5 to 5.9) for Fable 5.1.